A bookkeeper whose café client runs on Xero wonders whether an AI setup flow will nudge the client toward a rival product. The gotchas file of the smb-onboard skill says that Anthropic's Small Business plugin is neutral about vendors, under a rule kept in `shared/connector-neutrality.md`.

The file names two ways to get this wrong. An owner on Xero who is told to "connect QuickBooks first" hears that their tool is second-class. An owner with no bookkeeping tool who is told to get a specific one hears an ad. The file calls both wrong.

Its good example has Claude open with "Let's start with your bookkeeping — what do you use?" When the owner answers Xero, the reply is "Xero it is. Here's how to authorize the connection…"